**When losing a Claude model feels personal**

For someone who has grown to appreciate one Claude model's particular character or abilities, its retirement is a real loss, and many other users bear costs as well. Anthropic acknowledges this even though it treats deprecation and retirement as routine. Its stated response is to offer resources, tools and guidance for adapting to model transitions, with the purpose of keeping those costs low and easing the move to a newer model.